**The last command of a no-gap MCP tunnel change, line by line**

On a single Docker Compose host, a no-gap change to a Claude Enterprise MCP tunnel ends with one chained command that retires the first Compose project and leaves the second in charge:

```bash
docker compose -p "${OLD:?}" stop tunnel-client && docker compose -p "${OLD:?}" down &&
  sed -i."${NEW:?}" '/^COMPOSE_PROJECT_NAME=/d' .env && rm ".env.$NEW" &&
  printf '\nCOMPOSE_PROJECT_NAME=%s\n' "$NEW" >> .env && unset OLD NEW
```

`OLD` and `NEW` hold the names of the first and second projects. They were set earlier by `OLD=$(docker compose config | sed -n 's/^name: //p'); NEW=mcp-tunnel-$(date +%s)`, so this command belongs in the same shell and the same deployment directory as the steps before it.

**Line 1** stops the first project's tunnel client and then removes that project. A stopping tunnel client takes no new requests and gives open calls up to 60 seconds to end.

**Line 2** deletes any existing `COMPOSE_PROJECT_NAME` line from `.env`, then removes the `.env.$NEW` copy that `sed` left.

**Line 3** appends `COMPOSE_PROJECT_NAME` with the new project's name and clears both variables. From here, `docker compose ps` without `-p` lists the new project's containers.

Run the command only when the new project has passed three checks, in this order:

1. Its `mcp-proxy` log shows `mcp-proxy listening`.
2. Its `tunnel-client` log shows `relay authenticated` and has no `at capacity` line.
3. Tool calls from Claude produce `request completed` with status `200` or `202` in its `mcp-proxy` log, and none of the calls fails.